Claude Tag connectors, plugins, and skills extend what Claude can reach when it works in Slack, including repositories, ticketing systems, data warehouses, and custom tools. An Owner or a Claude Tag admin configures them, choosing among three scopes: all of Slack, one workspace, or one channel. Claude Tag is available on Team and Enterprise plans on Anthropic's first-party service.